A plant that has already set its rates as environment variables is not asked for them again during Claude for Manufacturing setup. Claude first looks up the four `MFG_*` variables by name, never printing their contents, and marks each one it finds as "set in environment". For whatever remains among labor rate, burden rate, margin rules and downtime cost per hour, Claude asks for the real values, all of which are handled as commercially sensitive. This sequence opens group 10 of the `onboarding` skill's interview, the commercial rates group.